`dotnet new console` initializes the C# project for the Model Context Protocol (MCP) quickstart weather server. It runs inside a fresh `weather` directory, and the commands are identical on macOS/Linux and on Windows. The resulting project opens in an IDE such as Visual Studio or Rider. The Visual Studio project wizard is an alternative way to create the application.

```bash
mkdir weather
cd weather
dotnet new console
```